A Flutter app can show contradictory status while the Zoom Video SDK initializes, for example by handling success text as though it were a failure. The remedy for that case is to normalize success checks so that they account for both the returned success strings and the SDK constants. This advice sits in the "SDK initialization fails" entry of the Flutter troubleshooting guide in the partner-built Zoom plugin for Claude.